**Will employees see a "this may run code" prompt for plugins from our own company marketplace in Claude Desktop on 3P?**

Normally they won't. Your organization's plugins install and turn on in Claude Desktop on third-party (3P) without the confirmation that appears for plugins the organization didn't provide. Claude Desktop 20.10192.0 or later makes one exception. Suppose the page of a plugin from your marketplace says **Only adds instructions for Claude**, yet the files that Claude Desktop then downloads can do more than that, such as run code. In that case the app asks the user before it installs the plugin. If an employee reports a prompt on one of your plugins, check for that mismatch.